**FAQ: missing enums in v13 of the Claude C# SDK**

These answers cover C# code upgraded from v12 to v13, the first version that uses Claude API version `2026-10-21`.

*Where did `BetaManagedAgentsTextBlockType.Text` go?*
It was a single-member enum for a `required` property that can hold only one value. In v13 such a property is a `JsonElement` that the constructor fills in, the way `TextBlockParam.Type` already worked. Remove the assignment:

```csharp
new BetaManagedAgentsTextBlock { Text = "Hello Claude!" };
```

*Which classes should I search?*
Nearly every case is the `Type` property of a class under `Anthropic.Models.Beta`, in `Agents`, `DeploymentRuns`, `Deployments`, `Dreams`, `Environments`, `MemoryStores`, `Sessions`, `UserProfiles`, or `Vaults`.

*Is there a shorter way to build these objects?*
Yes, when a single required property remains, the class gains a constructor for it: `new BetaManagedAgentsTextBlock("Hello Claude!")`. With no required property left, write `new BetaManagedAgentsAlwaysAllowPolicy()`.

*How do I check the type of something I received?*
Compare strings instead of enum members:

```csharp
// v12
if (message.Type.Value() == BetaManagedAgentsAgentMessageEventType.AgentMessage) { }

// v13
if (message.Type.GetString() == "agent.message") { }
```

*Do I have to rewrite my union handling?*
No. `TryPick*`, `Switch`, and `Match` are unchanged and still tell a union's variants apart.

*Should I delete every `Type` assignment?*
No, optional properties such as `BetaManagedAgentsGlobToolConfigParams.Type` still have an enum. Two were renamed: use `Anthropic.Models.Beta.Agents.Type` for `BetaManagedAgentsBashToolConfigParamsType`, and `Anthropic.Models.Beta.Environments.Type` for `BetaPackagesType`.